Claude Code is not just autocomplete. It handles tasks that require reasoning across the repository rather than completing a single line. Examples include explaining an unfamiliar file, tracing a bug across services and drafting a migration plan. When a colleague asks "Is this just autocomplete?", Anthropic's Claude Code champion kit, a guide for engineers promoting adoption on their team, suggests a two-minute live demonstration of one such task.